Step 3 of the review-issue command in anthropics/claude-cookbooks, titled "Check for related context", applies when a GitHub issue references specific files or notebooks. In that case Claude is told to do three things. It reads the referenced files to understand the context. It checks whether the issue is valid, for example whether a reported broken link actually exists. It also looks for related issues or pull requests (PRs) that may address the same problem.